**When did dynamic workflows come to Claude Code, and can I use them on my plan?**

Anthropic announced dynamic workflows for Claude Code in its Claude changelog on May 28, 2026. The entry carries a Beta label and describes the feature as a research preview. The plans it names are Max, Team, and Enterprise, so check whether your subscription is one of those three.

For context, a dynamic workflow is a job in which Claude Code writes an orchestration script and runs tens to hundreds of subagents in parallel within one session. The Beta label, the research preview status and the list of plans all describe availability as of the May 28, 2026 announcement.